An ecologist finds generic advice about AI hard to map onto transect surveys and species counts. An exercise in AI Fluency for Scientists, a beta Claude Academy course, translates it to her field. She opens claude.ai, starts a new chat and sends this prompt with her field filled in:

```
My field is [your field]. I am thinking about using AI for four types of work: coming up with ideas, gathering data, analyzing data, and writing.

For each one, pick a real task from my field. Here in this chat, make me a simple but granular diagram of the workflow. Suggest who does each step: me, or the AI, and label the step with what is getting done.
```

Then she reviews who does what. She picks one step Claude assigned to AI that she would keep, and one assigned to her that she would gladly hand over. There is no right answer.